Claude Design can be used in any chat with Claude, and the design it produces opens beside the chat. A single design can contain several artboards on one canvas, each holding a separate format. A launch design, for instance, might have three: a LinkedIn square, a LinkedIn wide image and a US Letter one-pager for sales. Name each artboard you need in the request.